**Q: My manager heard Enterprise Frontier Safeguards is free. Should I really budget nothing for it?**

Budget nothing for Anthropic's side, but expect charges from your cloud provider. Anthropic doesn't charge for Enterprise Frontier Safeguards (EFS), the beta feature you can turn on for workspaces on Claude Platform on AWS. Your cloud provider bills you for storage, reads, writes and key operations, along with any network transfer that applies.

Network transfer is the item people can overlook. Anthropic accesses your bucket, for both reads and writes, from its own regions, and that can affect what you pay for transfer. For an Amazon S3 bucket, Anthropic recommends `us-east-1`.